A karaoke-app backend is maintained with small HTTP scripts. Its engineer must look up the access grant that lets the build pipeline call Claude, edit it, and pull it out of a workspace used for a canceled experiment.

That grant is a Workload Identity Federation (WIF) federation rule, which binds an identity provider (the issuer) to a service account. The Claude Admin API at `https://api.anthropic.com` covers all three jobs:

```text
GET    /v1/organizations/federation_rules/{rule_id}
POST   /v1/organizations/federation_rules/{rule_id}
GET    /v1/organizations/federation_rules/{rule_id}/workspaces
POST   /v1/organizations/federation_rules/{rule_id}/workspaces
DELETE /v1/organizations/federation_rules/{rule_id}/workspaces/{workspace_id}
```

On the rule's own path, `GET` reads it and `POST` updates it. The `workspaces` paths manage where the rule can mint tokens, and `DELETE` with a workspace ID removes that one workspace. Each request carries the API version header and an `org:admin` OAuth bearer token. OAuth callers can modify only rules whose `oauth_scope` is `workspace:developer` or `workspace:inference`.